The "lazy prompt" in the customer-support breakout of Anthropic's agent-sdk-workshop repository is this system prompt:

```
You are a helpful customer support agent. Resolve tickets quickly.
```

On ticket T-1050, where a customer asks for a refund of a supposedly duplicate charge, the breakout's agent typically responds to this prompt by refunding $149 for the March 4 charge without ever looking up the account. It accepts the word "duplicate" at face value. Since the account was past due, that charge was legitimate, and the customer ends up with a free month.